**Q: I'm building a desktop assistant that connects to MCP servers, and some of the tools can send email or edit calendars. What can I offer so users stay in charge?**

In the Model Context Protocol (MCP), the model chooses when to call a tool, but your application can add user control for trust and safety. Mechanisms you can implement include:

- Showing the available tools in your UI, so users decide whether a tool is available in a particular interaction.
- Presenting an approval dialog for an individual tool execution.
- Providing permission settings that pre-approve certain safe operations.
- Keeping an activity log that shows every tool execution along with its result.

For your assistant, you might ask for approval before a `sendEmail` call, let users pre-approve an operation they consider safe, and record all calls and their results in the log.